**Is there some way to get at my Box files from Claude?**

Yes. The Claude plugin marketplace on claude.com lists a plugin named Box, at https://claude.com/marketplace/plugins/box. Its one-line description is "Find, analyze and create with Box content in Claude", which names three kinds of work: locating content that is stored in Box, analyzing that content, and creating with it. The longer description in the listing says that the Box plugin lets you work with your Box content directly from Claude Code, and the listing also links to the plugin's source.